Claude Platform on AWS places workspace access under the cloud provider's IAM. A policy there can name an individual workspace and either grant or deny access to it. Because the workspace is the isolation boundary for the Files API, such a policy is what determines who can reach the files uploaded to that workspace. Developers who intend to separate tenants by workspace on AWS should confirm how this access works before depending on it.